`inputSchema`, the schema for a Model Context Protocol (MCP) tool's arguments, allowed only three fields before SEP-2106: `type`, `properties` and `required`. That limit kept tool authors from using composition keywords such as `anyOf`, `oneOf` and `allOf`. The result schema, `outputSchema`, was restricted in the same way, to `type: "object"` with nothing more than `properties` and `required`. SEP-2106, created on 2026-01-06 and now Final, loosened both fields to support JSON Schema 2020-12.